**One parser for several plugin commands, and the case with nothing to parse**

A platform engineer named Ingrid wrote a small wrapper that reads the result of Claude Code plugin installs. She now wants it to handle removals, upgrades and on/off switches, and she expects to write four more parsers.

A single parser is enough. The `--json` option on `claude plugin uninstall`, `claude plugin update`, `claude plugin enable` and `claude plugin disable` prints the same object as `claude plugin install --json`: `command`, `outcome` and `message` on the last line of stdout, together with that subcommand's own fields.

```bash
claude plugin disable formatter --scope local --json
```

Her wrapper does need a branch for usage errors. When the command line itself is wrong, for example an invalid `--scope` value, Claude Code prints no result line. It exits `1` and writes the reason to stderr, so the wrapper should capture stderr and the exit code as well.